**Claude Code-only plugin components**

Claude Code-only components are plugin parts that Claude Code supports and that claude.ai and Cowork skip. Examples are language servers, executables in `bin/`, per-user configuration prompts, output styles and dependencies between plugins. Including them generally doesn't block installation on claude.ai or in Cowork. The exception is a top-level `bin/` directory, whose presence stops both of those apps from installing the plugin at all. Claude Code also loads the skills, commands, agents, hooks and MCP servers that a plugin carries.